Students on a physics homework site ask Claude to run simulations, and Claude executes code to produce the answers. The site's developer tracks activity through token reports and can't find any trace of those runs.

In the legacy Usage and Cost API, the usage endpoint (`/v1/organizations/usage_report/messages`) does not include code execution. It appears in the cost endpoint, `/v1/organizations/cost_report`, under `Code Execution Usage` in the description field. Grouping by description brings it out:

```bash
curl "https://api.anthropic.com/v1/organizations/cost_report?\
starting_at=2025-01-01T00:00:00Z&\
ending_at=2025-01-31T00:00:00Z&\
group_by[]=description" \
  -H "anthropic-version: 2026-10-21" \
  -H "x-api-key: $ANTHROPIC_ADMIN_KEY"
```

The costs are daily, in USD, written as decimal strings in cents. The call needs Admin API credentials for a Claude Console organization. Developers starting a new integration should use the Usage and Cost Analytics API, which is in beta.